**Full replacement in session agent updates**

Full replacement is how Claude Managed Agents (beta) treats an update to a session's `tools` or `mcp_servers`: whatever array the request provides becomes the new value of that field. Nothing is merged with the previous array. Keeping current entries takes three steps, which are to `GET` the session, modify the array that it returns, and `POST` the modified array back.